# Decision guide: which changes apply to an older self-hosted Claude Managed Agents release?

An upgrade of self-hosted Claude Managed Agents to 0.20.0 doesn't require installing the releases in between, but the changes accumulate. Find your release number in the name of the archive that you installed from, then work through the questions below. The changes listed for 0.16.0 and 0.17.0 also apply to these older releases. Everything here holds for both Kubernetes and Docker Compose.

**Are you on 0.15.0 or earlier?** Search your scripts, imports, and alerts for `cma-onprem`. The name becomes `cma-server`, so anything that names a command or an SDK helper package needs an update.

**Are you on 0.14.0 or earlier?** Three more decisions follow.

- *Encryption key.* The server won't start unless `CMA_STORE__CREDENTIALS_ENCRYPTION_KEY`, a database setting, is set. If you never had a key, schedule `cma-server reseal` for after the upgrade, because stored credentials don't work before then.
- *Web tools.* If any agent relies on `web_search` or `web_fetch`, turn on web tools, which are now off by default. Skipping this has two outcomes. An agent that names either tool and leaves that tool on can't start sessions. Any other agent loses the tools without an error.
- *Paused sessions.* A session that you paused individually in 0.14.0 can run again. If it has to stay stopped, pause its agent before you upgrade, and accept that this stops every session of that agent.

**Is your release older than 0.13.0?** Everything above still applies. In addition, follow `CHANGELOG.md` from the 0.13.0 archive.